When Claude Tag sometimes skips its Slack reply in a Claude Code self-hosted environment (public beta; Team and Enterprise plans), a settings file may be switching off the reply reminder hook that the control plane supplies. Managed settings can do this through `allowManagedHooksOnly` or through a `strictPluginOnlyCustomization` covering hooks. Four files can do it with a single key: `managed-settings.json`, `~/.claude/settings.json` for the runner user, and the repository's `.claude/settings.json` and `.claude/settings.local.json`. The key to search those four for is `disableAllHooks`.